**My eval budget was approved at 100 cases × 3 reps. I'd now like 5 reps. Can I go ahead under the same estimate?**

No. A cost estimate for a Claude app's eval holds only for the case count and rep count (repeats per case) written in its formula, `N cases × R reps × C`, where C is the cost per case. Going from 3 reps to 5 takes you from 300 case runs to 500, so recompute the total and present it again for approval. Adding or removing cases calls for the same step.

One more update comes after the full run completes: replace the projected cost with the measured one everywhere you wrote it down.